Autocomplete isn't helping a developer at a wedding-planning site. She has an Anthropic Java client in hand and wants a long-lived AI planner, but she can't find methods for agents or sessions when she looks at the top level of the client.

The path to Claude Managed Agents in the Anthropic Java SDK goes through the beta namespace, so each call starts with `client.beta()`. Three resources sit there:

- `client.beta().agents()` is for agents, the persistent objects that carry the model, system prompt and tools.
- `client.beta().environments()` is for environments, such as a cloud configuration with its networking settings.
- `client.beta().sessions()` is for sessions, each of which refers to an agent that already exists.

For the planner, `client.beta().agents().create(...)` runs once during setup. The site stores the returned ID and passes it to `client.beta().sessions().create(...)` whenever a couple asks for help.